The `zoom-meeting-sdk-unreal` skill belongs to the partner-built Zoom plugin in Anthropic's `knowledge-work-plugins` repository on GitHub. Its subject is the Zoom Meeting SDK for Unreal Engine. The skill's description says to use it "when building Unreal projects that embed Zoom meetings with C++ and Blueprint wrappers, including wrapper-to-SDK mapping concerns." Its file lives at `partner-built/zoom-plugin/skills/meeting-sdk/unreal/SKILL.md`, inside a Claude plugin for planning, building and debugging Zoom integrations.